**When answers must come from your own documents**

A developer may want Claude to tell users what a company's software engineering department did this year, drawing on that company's own report. The answer has to rest on that particular report and not only on what Claude learned in general training. The approach that suits this need retrieves the most relevant passage for each query and supplies it to Claude together with the question. It is called retrieval-augmented generation, or RAG, and the Claude Academy course on Claude with Google Cloud's Vertex AI walks through its full flow.